`claude-haiku-4-5` is the model that the Claude Academy course "Building with the Claude API" is written for, paired with the Anthropic Python SDK pinned as `anthropic<1`. Learners should keep both the model and the package version for the whole course. Newer models and newer package versions reject settings that later lessons teach, such as temperature and prefilled assistant messages.

```bash
%pip install "anthropic<1" python-dotenv
```

```python
model = "claude-haiku-4-5"
```